**Briefing: Anthropic's enterprise guide to securing coding agents**

*What it is.* "The enterprise guide to securing coding agents" appeared on claude.com with the date November 23, 2026. It explains how security and technical leaders can understand and bound risk as they scale Claude Code. The first two chapters scope the risk, and the next three bound it.

*Who it is for.* Organizations on Claude Team and Enterprise plans are the intended readers. The guide adds that the same principles and local controls apply when a company reaches Claude through a cloud provider such as AWS, Google Cloud, or Microsoft Azure.

*The example it opens with.* Salesforce standardized on Claude Code across its engineering organization and afterward reported 79% more pull requests merged per developer and 5% fewer total incidents.

*The stance on risk.* Jason Clinton, Deputy CISO at Anthropic, is quoted saying that a CISO's responsibility in the age of agentic AI is not to achieve zero risk. The job, in his words, is to make agentic risk "legible and bounded," so that leaders can deliberately accept what they can manage and "the business moves on our terms instead of around us."

*The model of defense.* The guide divides the defense of an AI agent into three components:

1. the model itself, which is probabilistic;
2. the environment around the model, which sets a hard ceiling;
3. external checks on the inputs coming in and the actions going out.

As agents do more, the guide says, leaders must mitigate risks like prompt injection and privilege abuse with layered controls, and it names checked permissions and bounded environments as examples.